**Hugging Face Skills: scope and structure of the plugin**

Hugging Face Skills is a plugin listed in the Claude plugin marketplace for working with the Hugging Face ecosystem. At its base it provides core Hugging Face Hub operations through the hf CLI, a command-line interface. Those operations include skill installation, repo management, jobs, datasets, models, Spaces, and discovery.

The marketplace listing describes a wider set of machine learning tasks built around that base. According to the listing, a user can train and fine-tune language models using TRL with cloud GPU infrastructure, create and manage datasets with SQL-based querying, run model evaluations, track experiments, and publish research papers. The listing says that all of this can be done without leaving Claude Code.

This work is divided among 8 specialized skills, each covering one area:

1. Model training
2. Dataset creation and management
3. Model evaluation
4. Compute job execution
5. Experiment tracking with Trackio
6. Research paper publishing
7. Reusable tool building
8. Hub operations via the HF CLI

Several of these skills correspond directly to the tasks that the listing advertises. Training, datasets, evaluation, experiment tracking and paper publishing each have a skill of their own, while the last skill in the list covers Hub operations carried out through the CLI. Compute job execution and reusable tool building complete the set.

One prerequisite is stated for the plugin. Hugging Face Skills requires a Hugging Face account, and it uses an HF_TOKEN for authentication.